A team lead is writing onboarding notes and wants one instruction that gets a plugin onto a new hire's machine, even though the new hire has not yet added the marketplace, the catalog that the plugin comes from. Claude Code 2.1.275 added a form of the install command that names both pieces:

```
/plugin install <plugin> --marketplace <source>
```

Here `<plugin>` is the plugin to install and `<source>` identifies the marketplace. The command offers to add the marketplace before it installs the plugin, so the order is marketplace first and plugin second. The lead can put this single line in the notes, filled in with the team's plugin and marketplace, and tell new hires to expect that offer.